Marcus has one credential for organization chores, an Admin API key, and plans to reuse it in a job that redirects where a Workspace's transcript copies are stored.

That credential doesn't fit the job. The setting belongs to `inference_data_privacy` in the Claude API's Update Workspace endpoint (`POST /v1/organizations/workspaces/{workspace_id}`, beta organization API, with the `anthropic-beta` value `efs-2026-10-01`). Setting this field calls for an OAuth token, or an API key that belongs to a user or a service account.

An Admin API key has one narrow allowance. It can set `safeguards_storage`, the member covering data that Anthropic's safeguards systems retain, to `none`. Even that works only if the organization is on zero data retention and the change doesn't detach storage. Changing `transcripts_storage` or `human_review` falls outside the allowance, so Marcus gives his job a service account's API key.